**Listing, reading and answering compliance review cases (TypeScript, beta)**

Answering a compliance review case is a POST to /v1/compliance/review/cases/{case_id}/respond, and the result is a `BetaComplianceReviewCase`, the same type that GET /v1/compliance/review/cases/{case_id} produces when reading one case. The collection at GET /v1/compliance/review/cases arrives as a `BetaComplianceReviewCasesPageCursor`. In the Anthropic TypeScript SDK these are the beta methods `respond`, `retrieve` and `list` under `client.beta.compliance.review.cases`.

```ts
client.beta.compliance.review.cases.list({ ...params })             // the collection
client.beta.compliance.review.cases.retrieve(caseID, { ...params }) // one case
client.beta.compliance.review.cases.respond(caseID, { ...params })  // respond to a case
```